**Keeping some plugin hooks in a file and others inline in Claude Code**

Suppose a Claude Code plugin keeps a `PreToolUse` check in `config/extra-hooks.json`, with the top-level wrapper that hooks files require:

```json
{
  "hooks": {
    "PreToolUse": [
      {
        "matcher": "Bash",
        "hooks": [
          { "type": "command", "command": "\"${CLAUDE_PLUGIN_ROOT}\"/scripts/check-command.sh" }
        ]
      }
    ]
  }
}
```

The author also wants a formatting hook written straight into the manifest, `plugin.json`. Both load together when the file path and the unwrapped event map are listed side by side as elements of an array under the manifest's `hooks` key:

```json
"hooks": ["./config/extra-hooks.json", { "PostToolUse": [{ "matcher": "Write|Edit", "hooks": [{ "type": "command", "command": "\"${CLAUDE_PLUGIN_ROOT}\"/scripts/format.sh" }] }] }]
```